**Q: If I tweak Claude's plan in the Claude Cookbook synthetic test data notebook and rerun the parsing code, will my edits get clobbered?**

A: They won't. The Python recipe "Generate synthetic test data for your prompt template" asks Claude to reason in `<planning>` tags before writing a test case, then pulls that plan out of the reply text, `result`:

```python
planning_match = re.search(r"<planning>(.*?)</planning>", result, re.DOTALL)
if planning_match and not planning_text:
    planning_text = "<planning>\n" + planning_match.group(1).strip() + "\n</planning>"
```

The condition `not planning_text` means the plan is saved only when `planning_text` is not already set, as on the first run where it is `None`. An existing or edited plan stays as it is. The saved value is re-wrapped in `<planning>` tags.